**Our project file pins `Anthropic` at a 3.X version. That's the official SDK, right?**

*The package is literally named after the company, so I've always told my team we're on Anthropic's own C# client.*

At 3.X you aren't. Two separate C# SDKs have used the NuGet name `Anthropic`. Releases numbered 3.X and below were the community-built tryAGI SDK. The official Anthropic SDK for C# holds the name as of version 10 and later.

That leaves your team with a choice. Moving to version 10 or above of `Anthropic` puts you on the official SDK for the Claude API. If you need to keep the client you have been using, change the package reference to `tryAGI.Anthropic`, which is the tryAGI SDK's new home on NuGet.